`policy_attestations` in the response to a Claude API user profile update shows whether an end customer's zero data retention (ZDR) eligibility mark is gone. After you set `efs_edc_20261119` to `null`, the key no longer appears in that field. In the Python SDK:

```python
profile = client.beta.user_profiles.update(
    "uprof_011CZkZCu8hGbp5mYRQgUmz9",
    policy_attestations={"efs_edc_20261119": None},
    betas=["platform-efs-attestation-2026-11-05"],
)
print(profile.policy_attestations)
```

The response confirms that the mark was removed. It doesn't mean the customer's ZDR requests have stopped, which you must handle before making this call.